**Claude's bash tool hung on a command that asked for a password. Can I get prompts or editors like vim working?**

No, interactive commands are outside what the bash tool session supports. It can't run `vim`, `less`, password prompts, or anything else that waits for input on stdin. A command stuck waiting for input never completes, so it blocks the bash session your application maintains for Claude.

Protect against this by giving every command a deadline. When time runs out, stop the shell and everything the command started, restart the session, and return a `tool_result` with `is_error` set to `true` and a message such as "Error: command did not finish within 30 seconds".